Control `id` values offer a partial way to notice gaps in the Compliance API's Security posture response, which leaves out some controls that the Security posture page counts and does not name them. Comparing them with the organization's earlier responses finds a control that was listed before and is now omitted, but never one that no response has listed. Omitted controls can lower both the passed number and the total, and none of them may be counted as Passed.